Effort, Claude's parameter for trading response thoroughness against token efficiency, is eligible for zero data retention, but with a condition attached. Requests to the Messages API endpoint `/v1/messages` that use `effort` qualify, and restrictions apply to Covered Models. A developer should therefore not read the status as a blanket yes for every model that supports effort. The same `/v1/messages` usage is eligible under HIPAA as well.